"Company 101" is the company background part of the report that the initiating-coverage skill assembles in Anthropic's anthropics/financial-services repository. Its eight sections are Company Description, Company History, Management Team, Products & Services, Customers & Go-to-Market, Industry Overview, Competitive Landscape and TAM Analysis, where TAM stands for total addressable market. Management Team provides a 300-400 word bio for each of 3-4 key executives and covers governance structure. Competitive Landscape addresses 5-10 key competitors.